**`The server's response is not a valid MCP response, so it was not read`**

Claude Code reports this error when an MCP (Model Context Protocol) server replies with something that isn't a valid MCP response, so Claude Code did not read the reply. Two steps follow. Before retrying, check whether the request ran. Also report the error to the author of the MCP server.